To see the marketplaces where an organization's Plugins live, a caller needs a listing that reaches past the organization's own marketplaces and also includes the personal marketplaces of its members. The Claude API provides such a listing, ordered from newest to oldest, through this request:

```
GET /v1/organizations/plugin_marketplaces
```

Among the beta organization endpoints of the Claude API reference, this operation is titled List Plugin Marketplaces.